**The biography of one thinking block**

A thinking block is the reasoning Claude emits before its visible reply when thinking is enabled on a Claude API request. Following a single block through a tool exchange shows how long it lives and what it costs.

*Birth.* The opening request holds the tools configuration and a user message, for instance a question about a late shipment. Claude answers with three pieces: the thinking block, some text and a request to use a tool. All three are billed as output tokens, and together with the request's input they occupy the context window, the text Claude can reference while responding.

*Return trip.* Your code runs the tool and sends a second request repeating every block from the first turn plus the `tool_result`. The thinking block travels back complete, unaltered and with its signature, which the API checks cryptographically to confirm the block is authentic. Everything in this turn counts toward the window, and whatever Claude generates is billed as output.

*Fork in the road.* The third request carries the earlier inputs and output forward and adds the next `user` message. The model now decides the block's fate. Claude Haiku 4.5 is among the models that strip previous thinking: pass the block back and the API discards it, so its tokens stop counting while every other earlier block still counts. Claude Sonnet 4.6 is among the models that keep previous thinking: the block remains until thinking block clearing, a context editing strategy, removes it.

*Successor.* On either model, the new `user` turn lies outside the tool use cycle, so Claude writes a fresh thinking block and continues from it. That new block, part of the current `assistant` turn, takes up window space.